**Walkthrough: two settings edits in the middle of a Claude Code session**

An engineer working with Opus 5.5 opens his user settings file during a session and makes two edits:

```json
{
  "outputStyle": "Learning",
  "modelSettings": {
    "claude-opus-5-5": {
      "effortLevel": "xhigh"
    }
  }
}
```

**The style edit.** `outputStyle` names a saved set of instructions for Claude's role, tone, and output format. A change made while a session is running takes hold with the next message, so his next prompt is answered in the built-in Learning style.

**The effort edit, first question: is the key right?** He runs the `[1m]` form of the model and wonders whether it needs a separate entry. It doesn't. Claude Code files `modelSettings` entries under a model's canonical name, `claude-opus-5-5` in this case, and maps the alias, date-suffixed, `[1m]`, and recognized provider-specific IDs of that model onto the one entry.

**The effort edit, second question: does this file win?** Effort is resolved separately for every model. Claude Code looks for the highest-precedence settings file that sets an `effortLevel` for the model in `modelSettings` or a top-level `effortLevel` that applies to it. His organization's managed settings contain an `effortLevel` that covers Opus 5.5, and managed settings outrank a level saved in user settings, so his `xhigh` is not the level used. Had the managed value not applied to Opus 5.5, with no other higher-precedence file setting one, his entry would have counted. A saved level can also be overridden by launching with the `--effort` flag.